If the evidence in an investigation points to something impossible, the first suspect should be the instrument that produced it. Anthropic's On-Call Kit illustrates this with an invented case: code appears to have been reverted because a code-search tool finds nothing, when in fact the tool has silently classed files with multibyte UTF-8 as binary. The lesson is recorded as the example GOTCHA, a one-line entry for a tool or environment surprise, in the kit's `lessons.md` incident log template.